**Worked example: scheduling Compliance API polls for remote sessions**

A Claude Enterprise organization keeps an export of its remote sessions, such as cloud Cowork sessions, and wants it to stay current.

**First run, starting December 3, 2026 at 10:00 UTC.** The job lists every session in the default order, newest `created_at` first. It pages until `next_page` is `null` and fetches the transcripts. Both steps done, the run is complete, and this initial listing counts as a run. The job stores 10:00 as the start time.

**Second run.** The job subtracts about 2 hours from the stored start, giving 08:00:

```bash
curl --fail-with-body -sS -G \
  "https://api.anthropic.com/v1/compliance/apps/sessions/remote" \
  -H "x-api-key: $ANTHROPIC_COMPLIANCE_ACCESS_KEY" \
  -H "anthropic-version: 2026-10-21" \
  --data-urlencode "order_by=updated_at" \
  --data-urlencode "updated_at.gte=2026-12-03T08:00:00Z" \
  --data-urlencode "limit=500"
```

Here `updated_at` means the latest transcript activity. Results arrive least recently active first, and may include sessions last active shortly before 08:00. `updated_at.gt` is also accepted. The margin is measured from the run start and never from the newest `updated_at` seen, because that value can lag by 1 hour or more in a long turn, and one session's time can be stored after another's later time.

The job follows `next_page` to `null` with unchanged parameters. Suppose one session appears twice, from overlap or from activity during the run. The job keeps the latest entry by `id`, fetches the transcript again even when `updated_at` is unchanged, and deduplicates messages on `id`.

**After a six-week outage.** The first page's time bound must fall within the last 30 days, and the stored start no longer allows that. The job does one full default-order listing, then goes back to polling.